Showing a file's contents while claude-opus-5-6 writes them, then reading the assembled tool input, follows one pattern in the Claude API Python SDK:

```python
client = anthropic.Anthropic()

make_file = {
    "name": "make_file",
    "description": "Write text to a file",
    "eager_input_streaming": True,
    "input_schema": {
        "type": "object",
        "properties": {
            "filename": {"type": "string"},
            "lines_of_text": {"type": "array"},
        },
        "required": ["filename", "lines_of_text"],
    },
}

with client.messages.stream(
    max_tokens=65536,
    model="claude-opus-5-6",
    tools=[make_file],
    messages=[
        {"role": "user", "content": "Save a long short story as story.txt."}
    ],
) as stream:
    for event in stream:
        if event.type == "input_json":
            print(event.partial_json, end="", flush=True)
    final_message = stream.get_final_message()

inputs = [
    block.input
    for block in final_message.content
    if block.type == "tool_use"
]
```

The loop handles fragments, and the final message's `tool_use` blocks expose the whole value as `block.input`. The `eager_input_streaming` key activates fine-grained tool streaming, whose input is not validated and may be partial or invalid JSON.